"Never edit anything under `vendor/`," a game developer wrote in the first prompt to his refactoring agent. Three hours and many tool calls later, the agent changed a file there, and he could not work out why.

One likely cause in the Claude Agent SDK is compaction. When a conversation grows long, the SDK replaces older messages with a summary, so specific instructions from early in the conversation may not be preserved. A rule stated once in the opening prompt is part of that older history.

The fix is to move persistent rules out of the initial prompt and into the project's CLAUDE.md file, which the SDK loads via `settingSources`. CLAUDE.md content is re-injected on every request, so the `vendor/` rule is still present after the history has been summarized.